`--continue` or `--resume` without any system prompt flags does not strip the custom text from a Claude Code conversation. Under the default behavior, the prompt recorded on the first request, flag text included, stays in force.

```bash
claude --system-prompt "You are a Python expert"
claude --continue
```

Here the second launch still runs on "You are a Python expert". The absence of the flag takes effect only when the conversation is compacted or the user starts a new conversation.